**`body_mismatch` and beta headers in fallback credit**

In the Claude API's fallback credit beta, `body_mismatch` is the outcome reason for a retry whose fields, messages or betas differ from the refused request. Fallback credit lets a developer retry a refused request on another model without paying to cache the conversation twice, using the token in `stop_details.fallback_credit_token`. Betas count in the comparison. Apart from a short list of exempt ones, the retry has to send the same betas as the refused request, and none should be added or dropped because the model changed. Restoring the original set fixes the mismatch.